Nadia does front-end QA for an online shop. After each change made in Claude Code, she opens a browser, clicks through the checkout, and types up what she saw so that Claude can troubleshoot. The back-and-forth eats her afternoons.

She needs Claude to be able to drive a browser, and playwright-mcp provides that. It gives Claude browser automation capabilities for testing and troubleshooting. It is an MCP server, which means Claude Code connects to it through the Model Context Protocol using its built-in client. To set it up, Nadia exits any running Claude Code session, then runs `claude mcp add` followed by a server name (any name works) and the command that starts the server. On restart, Claude Code connects automatically, and the browser automation tools become available to Claude.